**Q: I'm new to Anthropic's Terraform tooling. Is there a way to look up an agent memory store on Amazon Bedrock from my configuration?**

Yes. The Anthropic Terraform provider, published from the GitHub repository anthropics/terraform-provider-anthropic, includes a data source called `anthropic_beta_bedrock_memory_store`. It retrieves a `memory_store` on Amazon Bedrock, which is a named container for agent memories. A memory store is attached to a session via `resources[]`.

```hcl
data "anthropic_beta_bedrock_memory_store" "example" {
  memory_store_id = "memstore_..."
}
```

The provider is in public beta. As development continues, there may be breaking changes that require updates to your configuration.